An internal help bot at an airline-catering company gets a question that its developer can't answer: "We manage our own encryption keys, so is the note I type when vouching for a Claude setting kept anywhere?"

The note is the comment on an attestation, a person's recorded statement of how the organization stands on a control (a recommended setting or practice) on the Security posture page in claude.ai. Anthropic does store it. For each control, it holds the latest attestation and whatever comment was saved with it. Customer-managed encryption keys don't change that, and the same is true of zero data retention for Claude Code and of a HIPAA-ready Enterprise plan.

The bot's answer should therefore be yes. It can't quote the note back, though, because neither the Compliance API's Activity Feed nor its results endpoint returns comments.